**Q: Ports for Claude Desktop? Is 443 enough?**

For most traffic, yes. Claude Desktop's traffic is HTTPS on port 443, with two kinds of exceptions.

The first is voice call audio, which falls outside that rule, so don't assume that opening 443 for HTTPS covers it.

The second is any custom port that you configure yourself. That can apply to three things: OTLP, an LLM gateway, or an MCP server. If your MCP server or gateway is set up on a different port, Claude Desktop's traffic to it uses that port, and your firewall rules need to account for it. Without such a custom port, everything other than voice call audio is HTTPS on 443.